# Review Comments on a Runbook for Claude Code Agent Teams

A colleague drafted a runbook for agent teams, the experimental Claude Code feature in which a lead session coordinates teammate sessions. The draft correctly begins by setting `CLAUDE_CODE_EXPERIMENTAL_AGENT_TEAMS=1`. These four lines need changes:

```text
1. Spawn an "approver" teammate to answer the other teammates' permission prompts.
2. In auto mode, tell one teammate you approve, and have it pass that on.
3. Announce plan changes to the whole team in a single message.
4. Assume --setting-sources limits every teammate on any version.
```

**Line 1.** Remove it. Agents message each other with the `SendMessage` tool, and such a message has no power to answer a permission prompt on your behalf. Moving the approver role to one of your other Claude Code sessions fails for the same reason. A person answers each prompt where it shows up, either in the lead session or in a split-pane teammate's own pane.

**Line 2.** The relay won't serve as approval. To the classifier in auto mode, another agent's statement that you approved something is untrusted input, and it isn't treated as your confirmation.

**Line 3.** Rewrite it as "send one message per recipient." A message is addressed to a single teammate by name, so reaching a team of four takes four messages. Delivery of each one happens automatically.

**Line 4.** Add the version condition. Starting the lead with `--setting-sources` makes teammates load from the same restricted list of settings sources. Before Claude Code v2.1.281, though, split-pane teammates loaded every settings source. Anyone who uses split panes should confirm that they run v2.1.281 or later before relying on the restriction.